**Questions and answers: the nextflow-development installation reference**

*Where does the reference live, and what does it cover?* It belongs to the nextflow-development skill in Anthropic's bio-research plugin, in the GitHub repository anthropics/knowledge-work-plugins. In order, its topics are a Nextflow quick install, Docker setup, Singularity setup for HPC (high-performance computing), the nf-core tools, verifying the installation, and common issues.

*What does a macOS user do for Docker?* The reference gives no package commands for Docker on macOS. It says to download Docker Desktop from https://docker.com/products/docker-desktop.

*How is Docker checked once it is installed?* A single command does it:

```bash
docker run hello-world
```

*Are the nf-core tools required?* No, the reference lists them as optional. They are a command-line package for working with nf-core pipelines, and they are installed through pip:

```bash
pip install nf-core
```

*What are those tools used for?* The reference highlights three commands. The first shows which pipelines are available, the second starts interactive parameter selection for the rnaseq pipeline, and the third downloads rnaseq with `-r 3.14.0` so that it can be used offline:

```bash
nf-core list
nf-core launch rnaseq
nf-core download rnaseq -r 3.14.0
```

*Does the final verification use the nf-core command?* It uses the `nextflow` command instead. The reference runs `nextflow run nf-core/demo -profile test,docker --outdir test_demo`, which executes the nf-core demo pipeline, and then lists the output with `ls test_demo/`.